# Decision Guide: Which Address Variable Does a Zoom App Need?

Three of the standard `.env` keys for the Zoom Apps SDK hold addresses, and each has a different requirement level. This guide separates them using the environment variables reference of the Zoom plugin, a partner-built Claude plugin in Anthropic's knowledge-work-plugins repository on GitHub.

**Is the address the OAuth callback URL?** Use `ZOOM_APP_REDIRECT_URI`. It is required, which puts it in the same group as the two credential keys, `ZOOM_APP_CLIENT_ID` (OAuth and app identity) and `ZOOM_APP_CLIENT_SECRET` (OAuth token exchange). Find the value in Zoom Marketplace by opening your Zoom App and then its OAuth allow list / redirect settings.

**Is it the URL that the Zoom client loads?** Use `ZOOM_APP_URL`. The plugin's reference says this key is usually required. Zoom Marketplace shows the value under your Zoom App's Basic Information, as the Development URL / Home URL.

**Is it an internal alias for the app's base URL?** Use `ZOOM_APP_BASE_URL`. This key is optional. The reference gives no Marketplace page for it; the developer sets it to the origin of the deployed app.

The three choices compare as follows:

| Variable | Required | Used for |
| --- | --- | --- |
| `ZOOM_APP_REDIRECT_URI` | Yes | OAuth callback URL |
| `ZOOM_APP_URL` | Usually | URL loaded by Zoom client |
| `ZOOM_APP_BASE_URL` | Optional | Internal base URL alias |

Two of the three addresses are therefore read from Zoom Marketplace, each on its own page, while the optional alias depends on where the app has been deployed.